**`rm -rf ~/$(cmd)` deletes a subfolder, not my home directory. Why does Claude Code object?**

It deletes a subfolder only if the substituted command prints something. When a command substitution trails a critical path (a directory Claude Code protects from `rm` and `rmdir`), Claude Code works out which path would be left if the substitution came back empty, and checks that path. In `rm -rf ~/$(cmd)`, empty output leaves your home directory as the target. Your home directory is a critical path, so the command is handled as a critical-path removal. Neither an allow rule nor a `PreToolUse` hook returning `"allow"` can approve it.